**`left_click` and `type`: reading their input in Python**

`left_click` and `type` are members of `computer_toolset_20260801`, Claude Platform's computer use toolset, and a Python handler reads their input differently. The `coordinate` of a `left_click` is optional, so use `tool_input.get("coordinate")`; without it, the click goes wherever the cursor currently sits. The characters for `type` come from `tool_input["text"]`. These placeholder handlers return text only:

```python
def click(coordinate=None):
    if coordinate is None:
        return "clicked at current cursor"
    x, y = coordinate
    return f"clicked at ({x}, {y})"


def type_text(text):
    return f"typed: {text}"
```